The head of a small creative agency is deciding whether to let staff start concepts with Claude. His question is practical: the team already works in several other apps, and he wants to know whether a draft can travel to them.

Claude Design, Anthropic's product in which Claude builds a first version of a visual from a description, connects with eight named tools: Adobe, Canva, Gamma, Lovable, Miro, Replit, Vercel, and Wix. Through these connections, designs, prototypes, and files move between the tools a team already uses. A staff member can send visuals and slides on from Claude Design and keep working on them in the destination app. Anthropic's Help Center has more about the destinations that are available.